**Q: I want to stop using a Claude Code plugin for a while, but I'd rather not remove it. Is uninstalling the only option from the command line?**

There is a separate command for this. `claude plugin disable [plugin] [options]` turns a plugin off and leaves it installed:

```bash
claude plugin disable formatter
```

Claude Code reports the result with the scope it acted on, such as `Successfully disabled plugin: formatter (scope: project)`. In a terminal the word `Successfully` is left out, and it stays when stdout or stderr isn't a terminal. Run the command from your shell or a script, outside a session. When you want the plugin back, `claude plugin enable formatter` turns it on again.